**Transparency log vs. Activity Feed: same thing?**

They are different. The Compliance API Activity Feed is where you receive Access Transparency events, the records of Anthropic personnel viewing your covered content. The transparency log, which is in beta, is what makes those events tamper-evident. It is a signed, append-only record, and your organization can verify it independently of Anthropic's serving systems. Pay attention to timing: an event is also committed to the transparency log when it is recorded after your organization's log has been created. That commitment is tied to the log's creation, so don't count on it for events recorded before the log existed.